**Did Apollo really credit its retention gain to nothing but switching models?**

That is what Tyler Phillips, AI Product Lead at Apollo, claimed about Claude 3.5 Haiku. In Anthropic's customer story about the sales engagement platform, he said: "When we deployed it in production, we saw a drastic retention spike, from 20% to 23%, solely driven by the model change." The attribution to the model change alone is his. Among its headline results, the customer story reported a 15% increase in customer retention rates. The deployment followed Apollo's blind test, in which Claude 3.5 Haiku earned a 76% preference rate.